To throw away your own auto mode customizations in Claude Code, one subcommand deletes the `autoMode` section from `~/.claude/settings.json`. Rules delivered through managed settings or the `--settings` flag survive, because only that user file is changed. You see a summary of the removal and the question `Reset auto mode configuration to defaults?` before anything is written, unless you add `--yes`. The subcommand is `claude auto-mode reset`:

```bash
claude auto-mode reset --yes
```